A JSON string and a Python dictionary are the two forms that a Claude API response can be turned into with helper methods in the Anthropic Python SDK. The SDK returns responses as Pydantic models, so a function that expects text or a `dict` needs a conversion first. For the string, call `to_json()` on the message; for the dictionary, call `to_dict()`.

```python
message = client.messages.create(...)

print(message.to_json())  # JSON string
print(message.to_dict())  # dictionary
```